Every laptop at Dmitri's manufacturing company sends web traffic through a proxy set in environment variables. He added an exception for the internal Claude Code sign-in host, yet model requests keep showing up in the proxy's logs.

That host is a Claude apps gateway, a self-hosted service between Claude Code and the model provider. When `HTTPS_PROXY` or `HTTP_PROXY` applies to the gateway host, sign-in needs one of two things: a proxy whose hostname resolves to private addresses, or the gateway host listed in `NO_PROXY` on developer machines.

Dmitri chose the second, but his laptops also set the lowercase `no_proxy`. On such machines the gateway host has to be added to that variable too; otherwise model requests still go through the proxy. With a gateway at `claude-gateway.internal.example.com`, that name belongs in both `NO_PROXY` and `no_proxy`.